**Q: What is the deal-tracker skill in Anthropic's financial-services repo, and what does it do?**

The deal-tracker skill belongs to the investment-banking plugin in Anthropic's GitHub repository anthropics/financial-services, where it is defined in `plugins/vertical-plugins/investment-banking/skills/deal-tracker/SKILL.md`. Its job is to follow multiple live deals at once, recording milestones, deadlines, action items and status updates for each. On top of those per-deal records, the skill maintains a deal pipeline view, meaning a look across all the deals being worked. It also surfaces upcoming deadlines and overdue items, so that dates approaching or already missed are brought to the team's attention.